Writing the rollout ticket for a weather data service, an engineer needs a checklist for running agent sandboxes as plain containers on a few chosen machines, since the nodes can't run gVisor or Kata.

In self-hosted Claude Managed Agents on Kubernetes, a single object covers both wishes: a Kubernetes RuntimeClass picks the runtime for sandbox pods and also the nodes they land on. For `runc`, the standard container runtime, the ticket gets four items in order:

1. Reserve the sandbox nodes with a label and a taint.
2. Create the `runc` RuntimeClass.
3. Name that class in `cma-values.yaml`, the sandbox values file.
4. Install or update the sandbox chart with Helm.

The ticket also notes that the cluster must be outside Google Kubernetes Engine (GKE), and that under `runc` a flaw in the shared kernel can give an agent control of the node and its pods.